Imagine a Claude API conversation in which the cache matches through the tools, the system prompt and the first few turns, then misses on everything later. One cause is that the API removed an earlier reasoning block that wasn't preserved on that request, which alters the prefix from that point forward and touches only cached messages. No such miss comes from returning, unmodified, blocks that the receiving model is able to read. These are thinking blocks: prompt caching stores them with other content from past assistant turns and counts them as input tokens on a cache read.